A word-guessing game keeps the answer in its system prompt, with a rule that Claude must not reveal it. Games run long, and the developer plans a custom prompt for the automatic summaries of earlier turns.

Those summaries come from threshold compaction, the beta `compact_20260112` edit in the Claude Messages API (header `compact-2026-01-12`). On Claude Opus 5.6 and Claude Sonnet 5.6, the default summarization prompt handles protected values in three ways. It tells Claude to omit values that the system prompt or system messages say not to reveal, it says to retain the rule guarding each value, and it permits including what the user shared.

Setting `instructions` discards that default entirely, so the game's prompt should repeat all three points, as in this Python edit:

```python
{
    "type": "compact_20260112",
    "instructions": "Summarize the game so far. Leave out values the system prompt or system messages say not to reveal, keep the rule protecting each value, and include what the user shared.",
}
```